A developer tells a dream to "fix the count in section Z" and finds the output unchanged. That outcome is typical in Claude Managed Agents, where dreams (a research preview on the Claude API that reorganizes agent memory) synthesize from their inputs instead of editing stored text, so imperative `instructions` aimed at specific lines usually have no effect. The right tool for altering a single memory is the Memory Stores API, used on the dream's output store.